Windsurf kept adding Claude capabilities after its launch. According to Anthropic's case study on the company, which names no particular Claude model version, it continued to enhance both its coding platform and Cascade, its AI coding agent. The examples that the case study gives are taking image inputs and making use of Claude's multimodal features.